"ok" is all that a food truck's prep-list assistant sends back after each saved change, and the developer wonders what a fuller confirmation should say. The assistant pairs `claude-haiku-5-5` with the Claude API's memory tool, in which the application executes Claude's file commands and reports each outcome in a `tool_result` block. The recommended success text names what happened:

* `create`: `"File created successfully at: {path}"`
* `insert`: `"The file {path} has been edited."`
* `delete`: `"Successfully deleted {path}"`
* `rename`: `"Successfully renamed {old_path} to {new_path}"`
* `str_replace`: `"The memory file has been edited."`, followed by a snippet of the edited file with line numbers

Removing yesterday's list would therefore return `Successfully deleted /memories/prep_monday.txt`. Among these five, `str_replace` alone adds file content to its confirmation. Other strings are allowed when an application needs them, since Claude reads whatever text comes back.